**How do I cancel Claude Pro? Can't find the button.**

The control is on the billing page of your settings. These steps apply to both paid plans, Pro and Max:

1. Log in to your Claude account.
2. Click your initials or name in the bottom left corner.
3. Go to Settings > Billing.
4. Find the Cancellation section and click "Cancel."

You keep the paid plan until your current billing period ends, which is when the cancellation takes effect. Check the date before you do it: cancelling must happen at least 24 hours before your next billing date if you want to avoid a charge for the following period.